Tool calls are not the only Model Context Protocol (MCP) requests that can take a long time. Reading a resource may be expensive, a prompt may need complex processing, and a sampling request may involve a lengthy interaction with the user. Giving each of these its own asynchronous mechanism would lead to protocol fragmentation. For that reason SEP-1686 (Tasks), created 2025-10-20 and kept as a historical design record, turned down async execution limited to tools and chose a general task primitive instead.